**A note to a new teammate about how our agent calls tools**

Welcome aboard. Before you read our session code, you should know that we use async tools in Claude Managed Agents, a beta feature available on select models. Ours is Claude Sonnet 5.6.

Start with the default. In an ordinary session, a tool call holds up the agent. If the call takes four minutes, the agent spends four minutes unable to answer the user or make progress on anything else. Async tools lift that restriction, so users can keep chatting and get replies while calls are in flight.

The price is a layer of indirection. In a session with async tools, the agent cannot call a tool directly. It writes a short script that makes the calls, and Anthropic's servers run that script. When a tool finishes, its result goes back to the calling script, and the agent reads what the script outputs.

You will see that we mix three kinds of tool: built-in ones, tools from an MCP server, and custom tools that our application answers. The same rule covers all three, and a call of any kind can run while the agent moves on.

New people often assume that "async" means "unlimited". It does not. Every call is still bound by its time limit, apart from calls that run as MCP Tasks.

One last boundary. The reporting team's service runs its own tool loop: it handles the cycle of model requests and tool results itself. Our session feature is not the one for them. An application built that way should use async tools on the Messages API instead.